`docker volume rm` erases a session volume permanently, and that is how space is recovered when the disk is full under self-hosted Claude Managed Agents on Docker Compose. Save anything you want first. A copy made through a container fails on a full disk, so on Linux write the files straight to a different disk:

```bash
(umask 077 && sudo tar \
  -C "$(docker volume inspect -f '{{.Mountpoint}}' <volume-name>)" \
  -cf - . > <file-on-another-disk>)
```

Then run `docker volume rm <volume-name>`.